**My on-call plan says: if our customer-managed key is down, list the organization webhook endpoints and delete the affected ones. Sound?**

That plan breaks at both steps. While Anthropic can't use the customer-managed encryption key on your default workspace, organization webhooks requests (Claude API beta) that need the key fail, usually with a `500`. An endpoint depends on the key once the key encrypts any of its values, and the failures fall out like this:

- List fails for all endpoints if even one depends on the key.
- Get and delete fail for the endpoints that depend on it.
- Create, update, and replace-secret requests usually fail for all endpoints.

Point the plan at restoring Anthropic's ability to use the key, followed by catching up on the events dropped in the meantime.